Recording a note on a candidate, contact, job or organization from Claude takes one of four tools: `add_candidate_note`, `add_contact_note`, `add_job_note` or `add_organization_note`. Existing notes on candidates, contacts and jobs can be read with `list_candidate_notes`, `list_contact_notes` and `list_job_notes`. These seven note tools come with the Manatal recruiting plugin in the Claude marketplace.